Claude Tag read-only mode restricts the manual changes that people make in claude.ai and in Slack. While the mode is on, some changes are allowed and others are refused, and a refusal applies to everyone, including an organization owner. The mode goes with the Claude Tag API, which is in beta under the beta header `experimental-claude-tag-2026-10-21`. Only Claude Enterprise organizations have access to the Claude Tag API.